A batch turn with server tools (tools the Claude API runs itself) can stop before its work is finished. Batches allow more loop iterations per turn than synchronous calls do, though the loop otherwise behaves identically, and the allowance can still run out. The developer then sends the returned content back in a follow-up request. If the beta Resumable Messages feature was enabled on the request, the paused content goes into a later batch with the result's resumption token. The marker for this state is the stop reason `pause_turn`.